The AGENTS.md file in the "Ship Your First Managed Agent" workshop asks the coding agent to use the platform's exact names whenever it explains something to the learner. The Claude Managed Agents terms it lists are agents, environments, sessions, events, skills, custom tools, multiagent, threads, memory stores and session outputs. The workshop is part of Anthropic's anthropics/cwc-workshops repository on GitHub.